The spec that Claude assembled for Omar, a service designer at a travel company, has the right content but doesn't sound like his team's documents. He also ends up rereading every line with equal suspicion, because he can't tell which parts need the closest check.

Two practices improve the draft in Claude Cowork. First, Omar drops an example spec that he likes into the working folder, the folder on his machine that Claude reads from and writes the spec back to. Claude then matches the example's structure and voice. Second, he adds this phrase to his prompt:

```
flag anything you're not confident about
```

The flagged passages tell him where to look first when he reviews the draft.